**DCF quality checks in the initiating-coverage skill**

The initiating-coverage skill, part of the equity-research plugin in Anthropic's anthropics/financial-services repository, sets quality checks for the discounted cash flow (DCF) work in Task 3, Valuation Analysis. The weighted average cost of capital (WACC) must be properly calculated, with its components documented. Terminal value should come to less than 70% of total enterprise value. Unlevered free cash flow has to be properly calculated from EBIT, the bridge from enterprise value to equity value must be correct, and the share count must be diluted shares, not basic shares.